The write-spec skill from Anthropic's product-management plugin does not stop once the product requirements document (PRD) is generated. Its final step, review and iterate, tells Claude to ask the user whether any sections need adjustment and to offer to expand specific sections. Claude is also told to offer follow-up artifacts, such as a design brief, an engineering ticket breakdown or a stakeholder pitch.